A self-taught programmer who runs a small online bookshop has so far sent only single prompts to a language model. She wants to learn the foundational ways of arranging model calls and asks which ones to study first.

Anthropic's Building Effective Agents Cookbook, kept at `patterns/agents` in the GitHub repository anthropics/claude-cookbooks, lists three workflows under the heading Basic Building Blocks:

- Prompt Chaining
- Routing
- Multi-LLM Parallelization, where LLM stands for large language model

These three are set apart from the cookbook's other category, Advanced Workflows, which gives her a short starting list. The cookbook offers minimal example implementations of workflows discussed in the blog post "Building Effective Agents" by Erik Schluntz and Barry Zhang. For detailed examples, she can open the Jupyter notebook titled Basic Workflows, `basic_workflows.ipynb`, in the same folder.